**Adverse event timing in Anthropic's clinical trial protocol skill**

Anthropic's life-sciences GitHub repository includes a clinical trial protocol skill, installed in Claude Code as `clinical-trial-protocol@life-sciences`. Its Step 4 reference file, `04-protocol-operations.md`, tells Claude how to draft a protocol's adverse event (AE) material and sets a target length for each part. Six of those parts are 8.3.4 Time Period and Frequency for Event Assessment and Follow-Up (50 lines), 8.3.5 Adverse Event Reporting (50 lines), 8.3.6 Serious Adverse Event Reporting (80 lines), 8.3.7 Reporting Events to Participants (30 lines), 8.3.8 Events of Special Interest (30 lines) and 8.3.9 Reporting of Pregnancy (40 lines).

Subsection 8.3.4 defines the collection window. It opens either at informed consent or at the first dose of study intervention, and the protocol must say which. AEs arising after consent but before the first dose are recorded as baseline conditions (medical history). For drugs, the window closes 30 days after the last dose. Device studies may collect for longer, specifying 90 days, 6 months or through the final visit according to device type and the potential for late effects. Long-acting agents and biologics may also extend the period. Serious adverse events (SAEs) related to the intervention are still collected past the 30 days, and a potentially related event that a participant brings to the site after that point is reported as an AE.

Within the window, AEs are assessed at every visit on the Schedule of Activities. Participants report new symptoms between visits, investigators ask "Have you had any health problems since your last visit?", and volunteered symptoms also count. Follow-up lasts until an AE resolves, stabilizes or is judged unlikely to resolve. AEs ongoing at study completion are followed until resolution or for a minimum of 30 days after the last dose. SAEs are followed until they resolve or stabilize.